An architecture studio's agent asks the studio's server to render a 3D walkthrough. A designer halts the agent, the log shows the call as failed, and yet the render machines keep working for another hour.

The studio uses a Claude Managed Agents session with async tools (beta, header `managed-agents-2026-04-01`). The server on Claude Platform can close a call, such as at an interrupt, and the call then has an error result that the developer didn't send. It appears on the session's stream. The render runs in the studio's own code, so the developer should stop it there if it must not continue.

Not every unexpected error result means a closed call. A denied call gets one too, and so does a built-in or MCP call that fails. The handler should match the error result to its render job before cancelling anything.